An email drafting tool records why each Claude reply ended. Its developer reads that value from the first streamed event, and every row in her table shows null.

She is reading too early. In a basic Claude Messages API text stream, the opening `message_start` event carries a message with empty `content`, `stop_reason: null` and initial `usage`, for example `{"input_tokens": 25, "output_tokens": 1}`. The stop reason arrives later, in a `message_delta` event, which reports top-level changes to the final message:

```sse
event: message_delta
data: {"type": "message_delta", "delta": {"stop_reason": "end_turn", "stop_sequence":null}, "usage": {"output_tokens": 15}}
```

Her logger can take `input_tokens` from `message_start`, then read `delta.stop_reason` from `message_delta`, which is `end_turn` here. Token counts in the `usage` field of `message_delta` are cumulative, so the 15 replaces the initial output count of 1 instead of being added to it.